**`decline_reason` and `recommendation`**

`decline_reason` and `recommendation` are the fields in `patches.json` that the Claude Security plugin for Claude Code uses for findings left without a patch. `decline_reason` appears on `declined` and `skipped_stale` units and explains why no patch was written, in a sentence the user can read. `recommendation` is optional and belongs to `declined` units only; it repeats the report's original fix recommendation so that the user still has it.

```json
"recommendation": "Whitelist the sort values and never format request data into the SQL string."
```